**Questions and answers about live translation in Claude**

*What does the feature do?*
It lets you and someone who speaks another language use one phone together while Claude translates aloud for both of you.

*When did it appear, and is it finished?*
The Claude changelog entry is dated December 17, 2026, and marks live translation as a beta. The entry files it under the Voice feature and the Individual account type.

*Can I use it?*
As of that announcement, you needed an iPhone or an Android phone and one of three plans: Pro, Max, or Ultra.

*Which languages does it handle?*
It covers every voice mode language, 50 in total.

*Should the other person be told?*
Yes. Anthropic advises letting the other person know that Claude is translating.

*Can I rely on the translation?*
Anthropic says that Claude can make mistakes when translating, and for that reason it tells users to double-check anything important. If a price, an address, or a date comes up in the conversation and matters to you, verify it before acting on it.